An existing entry wider than `/8` (IPv4) or `/32` (IPv6) can remain on a Claude organization's IP allowlist, and so can a list that already has more than 1,000 ranges. The breadth check applies to ranges being added, so think twice before you drop an oversized one, because it can't return. A single write through the Admin API (beta) is also capped at 450 additions plus removals. These three numbers are the size limits of the IP allowlist endpoints.